**Q: I'm fairly new to Managed Agents. My agent was happily calling tool after tool, then just stopped with `tool_use_limit_reached_error`. Did one of my API requests fail?**

No request failed. In the Claude API's beta Managed Agents sessions, a `session.error` event of type `tool_use_limit_reached_error` means the turn stopped at one of two limits on tool use. Read the error's `message`, which states the limit that applied.

A long run of tool calls points to the limit on tool-use rounds. A round is one model response that calls tools, together with running those tools. The other limit covers consecutive model responses that each request a single tool call and get cut off by the model's output or context limit before the call is complete.